**Tidying up old vaults and environments today. If a cron deployment still uses one that I archive, does it just log an error every hour forever?**

No, it pauses rather than failing repeatedly. Claude Managed Agents scheduled deployments (beta) treat an archived environment or vault as an unrecoverable session-creation error. The trigger records a failed deployment run and pauses the deployment. For an environment, the run's `error` looks like this:

```json
{
  "type": "environment_archived_error",
  "message": "environment `env_01abc` is archived"
}
```

The deployment's `paused_reason.error.type` mirrors that run's `error.type`. Check which deployments use a vault or environment before you archive it, since triggers missed while a deployment is paused are not backfilled.